**Q: I build my Zoom join options from a form, so some optional fields end up empty and the meeting number arrives in whatever format people type. What should I clean up before calling join?**

The partner-built Zoom plugin in Anthropic's knowledge-work-plugins repository covers this in its Meeting SDK preflight runbook, under "join payload hygiene." It asks for three things. Pass only valid values to the Zoom Meeting SDK join call. Avoid optional fields that are undefined. Normalize the meeting number so that it is a string of digits.

If rendering issues appear, the runbook suggests testing with safer default view settings. Payload field hygiene is also on its list of things to check when the meeting UI shows up black or blank.